**Q: Long Claude Code chats load slowly when I use VS Code over SSH. Someone said 2.1.334 fixed that for everybody. True?**

Only partly: the improvement is real, but it is stated for a narrower group. Claude Code 2.1.334 improved how fast long conversations finish loading in remote VS Code windows, meaning SSH, WSL and containers. It comes with two conditions: it applies on Pro and Max plans, and with no mods installed. If you are on Pro or Max, work over SSH and have no mods installed, you fall within the change. The 2.1.334 changelog entry does not claim the speedup for other plans or for setups with mods.